A product manager joining a new squad asks how closely she should work with the developers now that AI helps write the software. One reference point comes from DoorDash. In an Office Hours conversation with Boris Cherny, creator of Claude Code at Anthropic, co-founder and CTO Andy Fang said the company had reached a point where a lot of its best teams have designers and product managers embedded directly in the software development cycle. All of them, he said, are using Claude to empower themselves. Fang said this about many of DoorDash's best teams, not about every team. He raised it after describing how DoorDash encouraged functions adjacent to engineering to adopt Claude, including goals for designers to ship code to production.